A brand-new Claude conversation can read notes written in an earlier one even though the API retained none of them. In `06_memory.py`, from the Building blocks code-along in Anthropic's `anthropics/cwc-workshops` repository, the notes sit in the local folder `./sutro_memories/`. Claude issues `view` and `create` requests for paths under `/memories`, and the application's own code chooses the storage location. This client-side mechanism is the memory tool, and it is generally available.

```bash
python 06_memory.py
```